Step 5 of the Claude Code Migration Kit, a starter kit for large-scale language migrations with Claude Code, is named "Run it." The step begins with hello world and then moves to the smallest end-to-end command that the migrated binary supports. Its principle, in the words of the kit's README, is "Cheap proofs before expensive ones."